**Is `routes` a YAML list? How does lookup pick an entry?**

*Writing config for the MCP tunnel proxy (MCP tunnels on Claude Platform, research preview). I started with a list of route objects.*

Replace the list with a flat map of strings to strings (`map[string]string`). Each key is a subdomain or a full hostname, and each value is the upstream URL:

```yaml
tunnel_domain: tunnel.example.com
routes:
  wiki: http://10.0.0.5:8080
```

The domain and address here are placeholders.

Lookup has two steps. The proxy first tries the incoming hostname as an exact key. Failing that, it removes the `tunnel_domain` suffix (the tunnel's base domain) and looks for the subdomain that remains. A request for `wiki.tunnel.example.com` finds no exact key above, so the second step matches it to `wiki`.